XML tag names in a Claude prompt work best when they are descriptive and consistent: a name says what the tag contains, and the same name is reused across prompts. Nesting is the companion practice, used when content has a natural hierarchy. Both practices apply to current Claude models, including Claude 4.6 and later models and Claude Haiku 4.5. A set of documents is a typical hierarchy:

```xml
<documents>
  <document index="1">{{FIRST_TEXT}}</document>
  <document index="2">{{SECOND_TEXT}}</document>
</documents>
```